**Q: What stops invoice-chase from nagging someone who already paid me through another channel?**

A paid-in-the-last-14-days check does. The invoice-chase skill in Anthropic's Small Business plugin runs it across every connected processor and tells Claude to check PayPal, Stripe, Square and Shopify settlements before drafting anything. If any of them shows a recent payment, Claude flags it as "possibly paid — verify" instead of drafting a reminder. The skill's example is a customer who paid through Stripe on Friday and gets a QuickBooks-driven reminder on Monday. It calls that its single most damaging failure, because it is embarrassing, looks careless and lands on the customers who pay reliably.